# Compose and Helm compared for MCP tunnel operators

Teams admitted to the MCP tunnels research preview on Claude Platform (access is requested at https://claude.com/form/mcp-tunnels) may find themselves operating the tunnel stack under Docker Compose or under Helm. Several troubleshooting tasks look different in each.

| Task | Docker Compose | Helm |
| --- | --- | --- |
| Form of the setup component | The `setup` service | A pre-install hook Job |
| Applying a change to `routes` | `docker compose restart mcp-proxy` | `helm upgrade` |

**What stays the same.** In both forms, the setup component authenticates to the Tunnels API by trading an OIDC JWT through your federation rule. A rejected exchange therefore calls for one investigation on either platform, borrowed from Workload Identity Federation: the subject, the audience, the issuer, the JWKS and the lifetime.

The proxy's routing entries are also shared. Exposing an OAuth authorization server through the tunnel means giving it a named route next to the MCP server, then applying the change with the command from the table:

```yaml
routes:
  mcp: http://your-mcp-server:8080
  auth: http://your-auth-server:8080
```

**What Helm adds.** When the setup Job fails, it is left in the cluster so that you can inspect it:

```bash
kubectl logs job/mcp-tunnel-setup -n mcp-tunnel
```

Hook resources fall outside what Helm manages, which makes removing the Job your task. Before another attempt, uninstall the release and then delete the Job:

```bash
helm uninstall mcp-tunnel -n mcp-tunnel
kubectl -n mcp-tunnel delete job mcp-tunnel-setup
```